Signing keys for ID tokens should be fetched, never hardcoded, by an app that uses the beta feature signing in with Claude. They are published at `https://identity.anthropic.com/users/jwks.json`, which is the value of the `jwks_uri` field. The same configuration file gives `https://identity.anthropic.com/users` as the `issuer`. That file is the discovery document, and an app loads it from this URL:

```
https://identity.anthropic.com/users/.well-known/openid-configuration
```